**Where a list of moderation categories comes from**

A well-defined list of moderation categories is derived by reviewing concrete cases, so the cases come first. They need to cover both outcomes, content to flag and content to leave alone, and they should deliberately take in edge cases and hard scenarios. Writing this set of allowed and disallowed examples is the preparatory step to complete ahead of developing a Claude-based content moderation system.